Digging for a container's IP address to hard-code into a routing file, a developer on a tutoring-marketplace team pauses to reread the example he started from. It has no IP in it at all.

In the MCP tunnels quickstart for Claude Platform (research preview), the proxy's `config/mcp-proxy.yaml` says where to send Claude's calls to a private MCP server:

```yaml
routes:
  echo: http://hello-mcp:9000
```

Each piece traces to something else in the setup. The host `hello-mcp` is the service name in `docker-compose.yaml`. Port 9000 is where `hello_server.py` listens:

```python
mcp.run(transport="streamable-http", host="0.0.0.0", port=9000, stateless_http=True)
```

The key on the left, `echo`, is the subdomain Claude calls, making the sample reachable at `https://echo.<your-tunnel-domain>/mcp`.